The Batch API halves the token prices of Claude Opus 5.6, with a 50% discount on input and on output alike. The base prices it applies to are $4 per million input tokens and $20 per million output tokens. Batched requests to `claude-opus-5-6` thus work out to $2 for each million tokens of input and $10 for each million tokens of output.